**Q: Someone told me to "premise-probe" before my next eval round. Never heard the term. Does it apply to every change?**

Only to some. A premise probe is a one-case run ahead of the full pass in eval hill-climbing on a Claude app. Use it when the round changes something validated server-side at create or call time, such as a model parameter, a tool config or `effort`, as opposed to prompt content.

On that single case, confirm that the setting is accepted and, where the response exposes it, that it is echoed back. A loud validation error here is the cheap result. The costly one is a runner that degrades the config error into retries or scored zeros and then works through the whole set regardless.